One period of `running` is what a developer is looking at when reading a certain span in an OpenTelemetry trace from Claude Managed Agents with async tools. That period may be just a portion of the turn, because a turn that goes idle at `requires_action` is spread over more than one span. The span in question is called the turn span, and its length shouldn't be read as the length of the entire turn without checking for others. Managed Agents is in beta (header `managed-agents-2026-04-01`).